A solutions engineer at a travel agency tries to connect a registered bucket to one of the storage settings in his request, and the API says no. He needs to learn which setting refused it and for what reason.

The Claude API returns `storage_not_attachable` with HTTP status 400 in this situation. It belongs to the beta External Storage feature, where External Storage is a bucket registered from the organization's own cloud account. The code means this External Storage can't be attached to the setting named in `field`.

The answer comes in two parts. The details object, `BetaStorageNotAttachableErrorDetails`, identifies the setting:

```
error_code: "storage_not_attachable"
field: string
```

Here `field` is the request field at fault. The reason is in the error's `message`. His error handler should log both values, since one says where the problem is and the other says why.